**`⊘ Disabled for this project` status**

`⊘ Disabled for this project (re-enable via /mcp)` is the status Claude Code gives an MCP (Model Context Protocol) server that the project's `disabledMcpServers` list names. It appears in the output of `claude mcp list` and `claude mcp get <name>`. To turn the server back on, open the `/mcp` panel inside a Claude Code session:

```
/mcp
```